**Q: I asked Claude a follow-up question through the API and it acted like my first message never happened. Is there a setting I forgot to switch on so it remembers the chat?**

The behavior you saw is expected. Claude's API is stateless, meaning that it doesn't carry the conversation over from one request to the next. The Claude Cookbook guide "Retrieval augmented generation" (published July 2, 2024) makes this point in one of its evaluation's reference answers: to keep context across multiple turns, you send the full conversation history each time.

In practice, your application holds a conversation history array. Each new message gets appended to that array, and every subsequent API call includes the whole array. If your follow-up request contained only the latest question, Claude received none of the earlier turns.